**Q: Our Primary Owner applied the unified HIPAA configuration ten minutes ago. What do I turn on next to get Claude Science going?**

Nothing yet. Wait until at least an hour has passed since the configuration was applied. Then an Owner goes to **Organization settings > Capabilities** and turns on two settings in this order: **Cloud code execution and file creation**, followed by **Chat and Cowork unified**.

Use the wait to decide who should have **Chat and Cowork unified**, because turning it on gives it to everyone with a User, Admin or Owner role. Members you want to leave out need a custom role first. Claude Science is in beta, isn't covered by your Business Associate Agreement (BAA), and is enabled at your organization's own risk.